**Who, where, what and when: the four parts of a scheduled deployment**

In Claude Managed Agents, an agent does its work inside a session. A scheduled deployment (beta) lets the agent open those sessions autonomously on a cron schedule, so a recurring task finishes on a predictable cadence. You create deployments, manage them and inspect their run history with the Deployments API, part of the Claude API. Each deployment answers four questions.

*Who works?* An agent configuration, which is required.

*Where?* An environment configuration, also required. Files, GitHub, memory stores and vaults are optional, but `file` and `github_repository` resources need a cloud environment.

*On what?* At least one initial event, either `user.message` or `user.define_outcome`, which starts each session's work. In a deployment file for `ant apply`, the text under the frontmatter becomes the `user.message`.

*When?* A `schedule` holding a cron `expression` and a `timezone`. The C# and Go SDKs spell these `Schedule`, `Expression` and `Timezone`. Nothing finer than a minute can be scheduled.

The Python SDK call below answers all four, given existing `agent` and `environment` objects:

```python
deployment = client.beta.deployments.create(
    name="Weekly compliance scan",
    agent=agent.id,
    environment_id=environment.id,
    initial_events=[
        {
            "type": "user.message",
            "content": [{"type": "text", "text": "Run the weekly compliance scan."}],
        },
    ],
    schedule={
        "type": "cron",
        "expression": "0 20 * * 5",
        "timezone": "America/New_York",
    },
)
```

Here `agent` is the who, `environment_id` the where, `initial_events` the what and `schedule` the when: 20:00 New York time on day-of-week 5. On Claude Platform on AWS, the agent must also have been created with `execution_identity`.